**SEP-2106: what a client changes**

SEP-2106, the Final Model Context Protocol (MCP) proposal created 2026-01-06, names two steps for a client that wants to consume the new flexibility in tool results. First, the client accepts any JSON value in `structuredContent`: an object, an array, or a primitive such as `"string"`, `42`, `true` or `null`. Second, it validates that value against the tool's `outputSchema`, the JSON Schema describing the result, if the tool declares one. Old clients that skip these steps continue to work against object-only servers.